**Saving a Zoom screen share frame as an image file**

To store a Zoom Meeting SDK screen share frame as a picture on Windows, the partner-built Zoom plugin (anthropics/knowledge-work-plugins) uses OpenCV in a function called `saveFrameAsImage`. It reads the frame size with `GetStreamWidth()` and `GetStreamHeight()`, assembles the I420 planes into a matrix named `yuvFrame`, converts that matrix to BGR, and saves the result with `cv::imwrite(filename, bgrFrame)`. The color conversion is done by `cv::cvtColor` with the code `cv::COLOR_YUV2BGR_I420`.

```cpp
// Convert to BGR
cv::Mat bgrFrame;
cv::cvtColor(yuvFrame, bgrFrame, cv::COLOR_YUV2BGR_I420);

// Save
cv::imwrite(filename, bgrFrame);
```